Setting `"*"` to `"blocked"` in `toolPolicy`, the administrator's per-tool rules, and then allowing tools by name has a consequence for Gmail attachments. On a managed Google Gmail MCP server in Claude Desktop 19.56994.0 or later (third-party inference), the administrator must allow two tools by name for downloads to work: `get_message` and `download_gmail_attachment`. The second is the tool that Claude Desktop adds for opening and saving attachments.